**Q: Where's the org-wide switch for Claude Code in the desktop app?**

It's in the Claude Code admin settings console at https://claude.ai/admin-settings/claude-code, available to organizations on Team or Enterprise plans. The **Desktop** toggle controls whether users in your organization can access Claude Code in the Claude Desktop app. The same console has other toggles:

* **Cloud sessions** enables or disables cloud sessions for the organization.
* **Remote Control** enables or disables Remote Control for the organization.
* **Mobile simulators**, if you see it, lets you turn off the iOS Simulator pane and Claude's simulator tools for the organization.

In Enterprise organizations that have HIPAA enabled, **Desktop**, **Cloud sessions** and **Remote Control** are off by default.